Getting a file out of a Managed Agents session and onto local disk takes three steps in PHP. First, the session's files are listed with the `managed-agents-2026-04-01` beta, and an ID is picked from `data`. Second, the content for that ID is fetched. Third, `file_put_contents` writes it out. The fetch in the middle is done by `$client->beta->files->download()` in the Claude PHP SDK.

```php
$files = $client->beta->files->list(
    scopeID: $session->id,
    betas: ['managed-agents-2026-04-01'],
);
$fileId = $files->data[0]->id;
file_put_contents('output.txt', $client->beta->files->download($fileId));
```